**Q: What does `chats_count` actually count in Claude Compliance API project details?**

It counts the conversations contained in the project, and what qualifies as a conversation depends on a second field, the boolean `is_coordinated`. If `is_coordinated` is false, the project's conversations are chats, and `chats_count` is the number of those chats. If `is_coordinated` is true, the conversations are remote sessions, and `chats_count` reports them, counted up to 5,000. Despite the field's name, then, the number for a coordinated project refers to remote sessions. Both fields appear in the `ProjectRetrieveResponse` returned by `GET /v1/compliance/apps/projects/{project_id}`.